**New to the dreams resource. What operations does the Python SDK give me, and are cancelling and archiving a dream the same thing to call?**

Cancel and archive are separate methods with separate endpoints on `client.beta.dreams`, a beta resource in the Anthropic Python SDK. `cancel(dream_id)` sends POST /v1/dreams/{dream_id}/cancel, and `archive(dream_id)` sends POST /v1/dreams/{dream_id}/archive. Alongside them are `create(**params)`, which sends POST /v1/dreams, and `retrieve(dream_id)`, which sends GET /v1/dreams/{dream_id}. All four return a `BetaDream`. The fifth method, `list(**params)`, sends GET /v1/dreams and returns a `SyncPageCursor[BetaDream]`.

```python
client.beta.dreams.cancel(dream_id)   # BetaDream
client.beta.dreams.archive(dream_id)  # BetaDream
```